Halfway through a long code migration, Marcus finds that his agent needs exact details from files it opened much earlier. His current setup condenses the history every few thousand tokens, and those details disappear.

Marcus uses SDK-based context compaction, in which `tool_runner` in the Anthropic Python SDK (0.74.1 or later) swaps the whole history for a summary after a token threshold. His task calls for a high one. The Claude Cookbook of November 24, 2025 recommends 100k-150k tokens for tasks that require substantial historical context, because less frequent compaction preserves more raw detail.

```python
compaction_control={
    "enabled": True,
    "context_token_threshold": 150000,
}
```

The trade-off is cost: there are fewer compactions, but per-call costs are higher. This SDK method serves older models or setups that summarize with a cheaper model, while Opus 4.6 users are pointed to server-side compaction.